A health services researcher in Ohio is comparing tools that mask patient details in interview transcripts. One candidate mentions NHS numbers and postcodes, and she assumes from those British terms that it offers nothing aimed at American health data.

That candidate is Redacta, a plugin on the Claude marketplace that replaces patient identifiers and personal data with labelled tokens. Alongside NHS numbers and postcodes, it covers names, dates of birth, MRNs (medical record numbers), emails and phone numbers, and it includes a HIPAA Safe Harbor mode. Redacta's listing states that this mode exists without describing what the mode changes or how it is switched on, so the researcher can record it in her comparison as an included feature whose details she would still have to check.